**Q: Which roles can I give a service account when I update it in the Claude API, and how would I drop one down from admin?**

The Claude API's Update Service Account endpoint (`POST /v1/organizations/service_accounts/{service_account_id}`) has an optional `organization_role` body parameter that replaces the account's org-level role. It accepts two role values, `"admin"` and `"developer"`. To move an account from admin to developer, send:

```json
{
  "organization_role": "developer"
}
```

Omitting the parameter leaves the role alone, and so does sending `null`. Going the other way has an extra condition: setting the role to `admin` may need an interactive credential, either a user OAuth token or a Console session. The endpoint requires an OAuth access token with the `org:admin` scope.